**Beginner question: I use "never" in prompts just for emphasis, and I assume the model knows there are obvious exceptions. Is that safe with Claude Fable 5.2?**

Don't count on it inferring them. Claude Fable 5.2 treats an instruction containing "never" as absolute, so you have to spell out any exception.

Suppose the agent should still handle file deletion, but only after checking with you. This wording is read as a total ban:

```text
never delete files
```

This one keeps the action within the model's responsibility:

```text
ask for approval before deleting files
```

Scan memory, notes and instruction files for the same word, since cautious lines can build up there across sessions. Your own confirmation step for risky or irreversible actions should stay.